**Our review dashboard groups flagged Transcripts by model, and a group called `claude-managed-agents` appeared. We never picked that model.**

That value marks a message from a Claude Managed Agents session. Safety Case Transcripts in Enterprise Frontier Safeguards (beta) look different for those messages: `response` is `null`, and `request.metadata.user_id` holds the session's ID (`sesn_...`) in place of your own user ID. Branch on the model field, as in this Python check on a parsed Transcript:

```python
request = transcript["request"]
if request["model"] == "claude-managed-agents":
    session_id = request["metadata"]["user_id"]  # sesn_...
```

Skip your user lookup on that branch. Don't parse `request.messages` either, because it contains placeholder text and its wording can change.